**Q: How does the tres-rollup-rules skill find out which rollup rules my org already has?**

During its inventory step, the tres-rollup-rules skill in the TRES Finance plugin for Claude Code fetches them with a GraphQL query run through the TRES Finance MCP connector. A rollup rule consolidates repetitive sub-transactions into one entry per interval, daily or monthly.

```graphql
query ExistingRules { subTransactionRollupRule { totalCount results { id name interval status startDate endDate createdBy lastSuccessfulRunAt rule } } }
```

Each result carries the rule's id, name, interval, status, date range, creator and last successful run. The `rule` field holds the JSON config, with keys such as `internal_account_id`, `asset_id`, `platform`, `balance_factor` and `fees`. That config shows which wallet, asset and direction a rule targets.